**`content`, `stop_details.resumption` and `incomplete_content`**

These three fields describe a paused response in Resumable Messages (Claude API, beta). `content` lists the complete blocks, which go back in the next request. `stop_details.resumption` carries the token. `incomplete_content` displays unfinished output for information only, so its items stay out of `messages`.

```json
{
  "content": [{ "type": "thinking", "thinking": "", "signature": "EqQBCgIYAhIM..." }],
  "incomplete_content": [{ "type": "incomplete_text", "text": "An ind", "citations": null }],
  "stop_reason": "max_tokens",
  "stop_details": {
    "type": "max_tokens",
    "resumption": { "type": "available", "token": "Er0BCkYIBxgC..." }
  }
}
```

The excerpt leaves out `id`, `type` and `role`.